**Can an admin's edit in claude.ai go live on a pinned plugin?**

*I always assumed a pin blocks everything. Is that so for our organization-owned Claude Enterprise plugin when an administrator saves a version in claude.ai?*

Not always. A pin holds the plugin on a chosen served version, but the outcome of that save depends on where the pin was last set and which version was newest beforehand.

- **Pin last set through the Plugins API:** the save is stored and goes unserved until someone chooses it.
- **Pin last set in claude.ai, newest version was the served one or one waiting for its content scan:** the save might be served with nobody choosing it, and `served_version_pinned` remains `true`.
- **Pin last set in claude.ai, newest version was any other, such as your unserved upload:** the save is stored until chosen.